**How to pull organization-level events from the compliance activity feed**

The Claude API lists compliance activities at `GET /v1/compliance/activities`. These steps collect two setting changes and two one-off organization events.

1. Filter by type with `activity_types[]`:

```
GET /v1/compliance/activities?activity_types[]=org_analytics_api_capability_updated&activity_types[]=org_chat_cowork_unified_enabled&activity_types[]=org_chat_cowork_unified_disabled&activity_types[]=org_ban_appeal_submitted&activity_types[]=org_bulk_delete_initiated
```

2. Keep paging until `has_more` is `false`. A page can hold fewer than `limit` activities while more remain.

3. For the analytics API, read the direction from the values. A single type, `org_analytics_api_capability_updated` (`OrgAnalyticsAPICapabilityUpdated`), covers both enabling and disabling the organization's `analytics_api` capability. This abridged record shows the capability being enabled:

```json
{
  "type": "org_analytics_api_capability_updated",
  "previous_value": false,
  "current_value": true
}
```

`previous_value` is the state immediately before the change and `current_value` the state immediately after. Either boolean may be absent or null.

4. For the unified Chat and Cowork experience, the type name already gives the direction. `org_chat_cowork_unified_enabled` means the organization's setting was turned on, and `org_chat_cowork_unified_disabled` means it was turned off. Each can also include `previous_value` and `current_value`, which are optional and nullable and hold the setting's value just before and just after the change.

5. Treat the last two types as plain events with no before-and-after values. `org_ban_appeal_submitted` means a member asked Anthropic to review a ban on the organization. `org_bulk_delete_initiated` means that bulk deletion for the organization was initiated. Both carry an `actor`, plus the optional fields `id`, `created_at`, `organization_id` and `organization_uuid`.